**Annotated listing: a Claude Managed Agents definition in Ruby, one argument at a time**

The listing below creates an agent with the Ruby SDK's beta Managed Agents API. An agent is a persistent object that holds a model and its tools, and sessions refer to it later by ID.

```ruby
agent = client.beta.agents.create(
  name: "Issue Triage Helper",
  model: :"claude-opus-5-6",
  mcp_servers: [
    {type: "url", name: "github", url: "https://api.githubcopilot.com/mcp/"}
  ],
  tools: [
    {
      type: "agent_toolset_20260401",
      default_config: {permission_policy: {type: "auto"}},
      configs: [
        {name: "web_fetch", enabled: false},
        {name: "web_search", enabled: false}
      ]
    },
    {type: "mcp_toolset", mcp_server_name: "github"}
  ]
)
```

*`mcp_servers`.* Each MCP server that the agent connects to is one hash with three keys: `type: "url"`, a `name` and a `url`. Here the address is the GitHub MCP server's. The hash carries no token or other authentication.

*First entry in `tools`.* The type `agent_toolset_20260401` is the built-in toolset. Its `default_config` sets the default permission policy, which is `auto` in this listing. Its `configs` array picks out single tools by `name` and enables or disables them. Both web tools are off here; set `enabled` to true only when the job needs the web.

*Second entry in `tools`.* The `mcp_toolset` hash adds the MCP server's toolset. Its `mcp_server_name` repeats the `name` from `mcp_servers`, so `"github"` appears twice in the listing. Built-in and MCP toolsets share one array.

*What the listing leaves out.* Credentials belong in a vault, a separate object that stores them. A session attaches vaults by passing `vault_ids: [vault.id]` to `client.beta.sessions.create`, and those vaults must hold credentials for the MCP server URLs that the agent declares, in this case `https://api.githubcopilot.com/mcp/`.